Web search, opening web pages and the organization's connectors are usable in a Cowork project's own chat only when two things hold: Claude Desktop is deployed with the organization's own model provider, and the project coordinator is on. They then follow the settings used for tasks. Reading files from the project's folders needs just the first condition. To inspect a file Claude has read in the project chat, select it and it appears next to the conversation.